Nothing in a Claude Desktop on 3P conversation reports that a plugin failed to arrive, so an administrator who has deployed Claude Code managed settings that install a hook plugin should verify the result by hand. Two new sessions are needed, one task and one Code session, each receiving its first message from an account that has never loaded the plugin on the device being tested. If the hook ran in both, the deployment of the plugin hook is confirmed.